An app that integrates with Zoom AI Companion needs permission to reach three kinds of data, and the Zoom plugin's AI Companion Integration guide (anthropics/knowledge-work-plugins) assigns a required scope to each. Reading meeting data, summaries included, calls for `meeting:read:admin`. Getting at recordings and their transcripts depends on `recording:read:admin`. Reading the user data used for archives requires `user:read:admin`.